**I thought safety plans were something you write in the middle of a crisis. I feel okay today, so is the one linked from Claude even for me?**

A steadier day is the best time to make one. The safety plan offered through Claude's crisis support resources is a short, personal guide for hard moments, and making it when you feel a little steadier gives you something to come back to when things get harder. It can help anyone. It is especially helpful if you've experienced thoughts of suicide or self-harm, and it can also prepare you in case those thoughts ever come up. During a crisis, the plan doesn't replace crisis support: contact a helpline at claude.findahelpline.com, or emergency services if you're in immediate danger.